**Q: My user-scope MCP server's `headersHelper` runs from whatever folder I launch Claude Code in, right? That's how I remember it working.**

That was true before v2.1.238, when Claude Code ran these helpers from the directory you started it in. From v2.1.238 on, the header-generating command of a user-scope server runs in your configuration directory. That directory is `~/.claude` unless you set `CLAUDE_CONFIG_DIR`.

The same working directory applies to servers in managed MCP, servers from a claude.ai connector, and servers in an agent file from outside your project, including an agent file from an `--add-dir` directory. A relative path in any of these commands now resolves against the configuration directory. If your script relied on the launch folder, reference it by absolute path or put it on `PATH`.